**Hundreds of sessions here, and I can't archive them all. When restoring a database backup of self-hosted Claude Managed Agents, how do I narrow down whose files are in danger?**

Compare creation times with the time of the backup. In a restore, the sessions that can lose their `/workspace` files are the ones created since the backup.

On Kubernetes, each `sandboxclaims` object carries `.metadata.creationTimestamp`. Put the environment's namespace after `-n`, and on Google Kubernetes Engine write `sandboxes` in place of `sandboxclaims`:

```bash
kubectl -n cma get sandboxclaims -o 'custom-columns=NAME:.metadata.name,SESSION:.metadata.labels.anthropic\.com/session-id,SANDBOX:.status.sandbox.name,CREATED:.metadata.creationTimestamp'
```

With Docker Compose, `docker volume inspect <name>` shows when a session's volume was created.

This rule covers restores. A redeploy of release 0.16.x or earlier puts every session that ran after the upgrade at risk, whatever its creation time.